A workspace limit is a spend limit or rate limit that a Claude API organization sets on one of its workspaces as protection from overuse. It can't raise the organization's own limits. Availability depends on the platform. On Claude Platform on AWS, per-workspace rate limit configuration is not offered. On both Claude Platform on AWS and Claude Models on Google Cloud (Anthropic managed), spend limits are unavailable for the default workspace.